**The documents Claude makes for me always look generic. Other people's look polished. What are they doing differently?**

They are probably putting design language in the prompt. When a request has no design cues, Claude falls back on default styling for the document it creates. With specific wording, Claude can apply unique typography, color and formatting choices. Claude Academy's literature review prompt uses phrases such as "beautifully designed", "premium research tool" and "clear visual hierarchy" when it asks for a Word document. To judge the result, download and open the Word file, since the in-chat preview shows only basic structure and leaves out the design elements.